**Q: Where do I actually click to make Zoom send meeting events to my server? I've never set this up before.**

For most apps, the partner-built Zoom plugin's "Meeting Details with Event Subscription" guide (in `anthropics/knowledge-work-plugins`) recommends the Zoom Marketplace portal:

1. Open your app at marketplace.zoom.us.
2. Go to **Feature** → **Event Subscriptions**.
3. Click **Add Event Subscription**.
4. Enter a **Subscription name** and an **Event notification endpoint URL**. The guide's examples are "Meeting Events" and `https://yourapp.com/webhooks/zoom`.
5. Select the events: `meeting.started`, `meeting.ended`, `meeting.participant_joined` and `meeting.participant_left`.
6. Save and activate.

The endpoint URL is the address where your server receives Zoom's webhooks, and the guide requires it to be HTTPS.